A property manager wants her bot active in the tenants' group chat. The command asks for a group ID, and she can't see one anywhere in the Telegram app.

The Telegram plugin for Claude Code keys groups by supergroup ID, a negative number beginning with `-100`, such as `-1001654782309`. Telegram does not show it in its UI, so there are two ways to look it up. She can add @RawDataBot to the group temporarily; it dumps a JSON blob that includes the chat ID. Or she can add her own bot to the group and run `/telegram:access`, which shows recent groups whose messages were dropped. Once she has the number, she enables the group:

```
/telegram:access group add -1001654782309
```